Working on a TypeScript help widget for a video-editing product, a developer wants the large manual pages that Claude fetches to be cached, and assumes the edited output must be pushed into the history by hand.

The beta tool runner in the Claude API's TypeScript SDK, which executes tools for Claude, needs no such step. With `runner` from `client.beta.messages.toolRunner(...)`, fetch the tool response when the stop reason is `tool_use`, confirm that its `content` is not a string, and change the `tool_result` blocks in place. Setting `cache_control` enables prompt caching on them.

```typescript
for await (const message of runner) {
  const toolResultMessage =
    message.stop_reason === "tool_use" ? await runner.generateToolResponse() : null;

  if (toolResultMessage && typeof toolResultMessage.content !== "string") {
    for (const block of toolResultMessage.content) {
      if (block.type === "tool_result") {
        block.cache_control = { type: "ephemeral" };
      }
    }
  }
}
```

No `pushMessages` call is needed, because the runner auto-appends both the assistant message and the mutated response it holds.